**`/v1/messages/batches` falls outside ZDR and HIPAA readiness**

The `/v1/messages/batches` endpoint of the Claude API handles batch processing, which needs async storage and carries a 29-day retention period. For that reason it is not eligible for HIPAA readiness or for zero data retention (ZDR), whether Legacy ZDR or Enterprise Frontier Safeguards ZDR (EFS ZDR, in beta). The Batch API also refuses new batches for some organizations in two situations: under EFS ZDR, or with Anthropic Human Review turned off.